"Where do I tell Claude to send its traces?" asks a junior developer on an escape-room puzzle generator, after searching the app's configuration files and finding nothing.

The setting lives on Claude Platform, in the OpenTelemetry feature, and it is called a *destination*. A destination tells the Claude API two things: the OTLP endpoint of the team's observability platform, and how to authenticate with that endpoint. A person with the admin role adds one on the organization's OpenTelemetry settings page in the Claude Console.

Adding a destination has a consequence to understand beforehand. Anthropic will send traces of the organization's Claude Platform activity to the third-party provider's OTLP/HTTP endpoint that the admin specified, in accordance with the organization's provider terms and access controls. After delivery, the chosen service holds the data outside Anthropic, and that service's retention and access controls apply to it.